**I'm a developer working through a Claude Academy course, and one of the code samples fails because it uses a deprecated flag. Who do I tell, and am I stuck until it's corrected?**

Report it through the support messenger in the corner of the Claude Academy page. Include three things in your message: the course, the lesson, and the code sample that doesn't run. The report goes from there to the content team.

You aren't stuck in the meantime. There's no need to wait for a fix, so you can carry on and finish the course while the sample is still broken.